A CA certificate nearing expiry is no reason to archive an MCP tunnel on Claude Platform (research preview, access on request). Archiving would end the tunnel's connection intake for good. Anthropic verifies inner TLS to your proxy against the CA certificates registered on the tunnel, and two of them may be active at once, which lets old and new overlap. Add the replacement in the Claude Console's **Certificates** section, roll out the proxy with its new key pair, and check that traffic still passes. Retire the outgoing certificate with **Revoke**.